**Deciding whether an agent step was silent**

A Claude API response counts as silent, for the beta quiet-agent reminder pattern, when it has no `text` block with content in `block.text` and no `thinking` block with content in `block.thinking`. The test assumes thinking `display` is `"updates"`, where thinking text is a progress update. Each silent step adds one to the tally, while any visible output clears both the silence tally and the count of reminders sent. The Python example keeps the outcome in a variable named `spoke`:

```python
if spoke:
    quiet_steps = reminders = 0
else:
    quiet_steps += 1
```